`/tasks/items` is the collection path of the Zoom Tasks API, and it accepts two operations under the Tasks tag. A GET request lists tasks and has the operation ID `getMyTasks`, while a POST request creates a new task and has the operation ID `createTask`. An operation ID is the name an operation carries in the OpenAPI document. The partner-built Zoom plugin in Anthropic's knowledge-work-plugins repository lists both:

```
GET  /tasks/items   getMyTasks
POST /tasks/items   createTask
```